An incident-response consultancy builds an internal log-review tool on Claude and is approved for Anthropic's Cyber Verification Program, which gives approved organizations more access. Its lead developer reasons that proving ownership of any cloud account will carry the program to whichever platform the tool happens to run on.

Proving ownership is what a linked cloud account does: it is an AWS account, Google Cloud project, or Azure subscription that the organization has shown it administers, so that its programs can apply there. The link has a boundary, though. It can't make a program work on a platform that doesn't offer that program. Before entering any account ID in the Verification Portal, the developer should check the Claude Help Center article on the Cyber Verification Program (https://support.claude.com/en/articles/14604842), which lists the platforms that offer it, and confirm that the tool's platform is among them.